**Character rules for a project tag value**

A project tag value sent through the Claude Admin API (project tags are in beta) must be 1–256 characters long. Spaces and commas are allowed. The value can't begin or end with whitespace, and it can't begin with `anthropic:` in any mix of upper and lower case. Tabs, line breaks and other control characters are not permitted. Neither are invisible characters, a group that includes zero-width spaces and the joiners inside combined emoji.